**One request or two to grab the newest plugin build?**

*I was told `latest` works anywhere a version goes in the Plugins API, so I figured a single download call would do.*

That is only half right. In the Claude Enterprise Plugins API, `GET /v1/organizations/plugins/{plugin_id}/versions/{version}` accepts the literal `latest` and resolves it to whatever `latest_version_id` identifies when the request arrives. The download endpoint, `GET /v1/organizations/plugins/{plugin_id}/versions/{version}/content`, requires a real version ID with the `pluginver_` prefix.

Get the ID first, in one of these ways:

- Read the plugin and take `latest_version_id`, or `served_version_id` for the version members are served.
- Call `GET /v1/organizations/plugins/{plugin_id}/versions/latest` and use the returned `id`.

Then request `/content` with that ID.